Migration off the `coordinator` type in Claude Managed Agents (beta) consists of one agent update carrying a complete `multiagent` block. Set `type` to `"multiagent_20261001"`, list the callable agents in `subagents.predefined_agents` in the form they already have, and add `advisor` if the agent has an advisor model.

```json
{
  "multiagent": {
    "type": "multiagent_20261001",
    "subagents": {
      "type": "enabled",
      "predefined_agents": [
        { "type": "agent", "id": "agent_01HqR2k7vXbZ9mNpL3wYcT" }
      ]
    },
    "advisor": { "type": "enabled", "model": "claude-opus-5-6" }
  }
}
```

Since `workflows` and `subagents.inline_agents` are omitted, both default to enabled. Amazon Bedrock doesn't offer this type.